A Python developer behind a museum audio-guide chat searches for a special asynchronous endpoint to summarize visitors' long conversations without blocking them. Background compaction on the Claude API needs only an ordinary `client.beta.messages.create` call, run through the language's own concurrency tool. It is in beta on select models.

```python
from concurrent.futures import ThreadPoolExecutor

executor = ThreadPoolExecutor(max_workers=1)

sent = len(history)
pending = executor.submit(
    client.beta.messages.create,
    model="claude-opus-5-6",
    max_tokens=16000,
    system=SYSTEM,
    betas=["compact-2026-09-04"],
    messages=history.copy(),
    compaction={"type": "summarize"},
)
```

The `compaction` parameter and the beta header make this a compaction request. `sent` records how many messages went out, which the later swap needs. The request receives a copy of the history, and the original list keeps receiving new turns. `executor.submit` hands back a future, so the guide proceeds to the visitor's next question without waiting. Start only one such request at a time.